A museum gift-shop site answers product questions through the Claude API. When a configuration scores too low, its developer can move up a model tier or turn up effort, and she has been treating the two moves as equally dependable.

The measurements don't support that. At fixed effort, the higher tier scored better in every measured pair. Along the effort axis, quality is only weakly monotone: in one measured model family the high notch drew below the low notch on single-run screens, a tie within noise. The staircase walk, a stepwise search over a grid of tiers (rows) and effort notches (columns), is built around this difference. It rests on quality rising with tier and never leans on extra effort lifting the score. She should name the tier assumption in her plan and re-measure both axes on her own eval.